**Keeping staging and apply limits the same in commerce-agents**

Guardrail limits are consulted when the backend stages a merchant change and once more when the change is applied. The apply step re-checks against the limits in the config given to the server, and that config is used as given. Developers building on merchant-mcp-server in anthropics/commerce-agents are therefore told to keep those limits identical to the ones their backend stages under. The object holding them is the `MerchantAgentConfig` passed to `build_server`.